Before his firm set up a Claude organization, Tomás, an accountant, took two Claude Academy courses on a personal Claude account registered with his work email. Now he wants them counted under the firm. Because his personal account and his company sign-in share one email address, he can move them. He signs in to Academy with his organization, then moves the courses from the Your learning page or from each course's own page. His colleague Aiko is in a different position: her personal account uses a private address. Claude Academy can't move courses between Claude accounts whose email addresses differ, so her enrollments and progress stay on the personal account.